**Start again: a no-token option in Resumable Messages**

Start again is a recovery choice in Resumable Messages, the Claude Platform beta enabled by the header `resumption-2026-10-08`. It applies when a turn is unfinished and you have no resumption token that you can use. Send the request with no token and leave out the blocks of that turn. Then remove the turn's output from your display.